**Ruby question: does `feed_messages` on the Anthropic tool runner want an array of messages? And do I add the tool result myself after `next_message`?**

No on both counts. In the Ruby SDK's tool runner (beta), which runs Claude's tool calls for you, `feed_messages` takes a splat, so you pass the message hash without wrapping it in an array. `next_message` advances the loop once, and the assistant message and tool result are already in `runner.params[:messages]` when it returns. Between steps, `runner.params.update` changes request parameters in place, and `run_until_finished` completes the loop. Here `GetWeather` is your own tool class:

```ruby
runner = client.beta.messages.tool_runner(
  model: Anthropic::Model::CLAUDE_OPUS_5_6,
  max_tokens: 1024,
  max_iterations: 10,
  tools: [GetWeather.new],
  messages: [{role: "user", content: "What's the weather in San Francisco?"}]
)

message = runner.next_message
runner.feed_messages({role: "user", content: "Also check Boston."})
runner.params.update(max_tokens: 2048)
runner.run_until_finished
```